**One writer or many: protecting agent updates**

Who else can modify an agent decides how to update it in Claude Managed Agents (beta). If two scripts or people might write at the same time, a stale update should fail instead of applying blindly. Sending the version you last saw gives that protection, because the API answers with a 409 when it no longer matches. If only one process ever touches the agent, for instance a CI job syncing definitions from a repository, the check can be skipped. The control in both cases is the `version` field of `agents.update`.